The Claude Opus family spans three price levels, quoted in USD per million tokens (MTok) as base input / output. Claude Opus 5.6 and Claude Opus 5.5 cost $4 / $20. Claude Opus 5, Claude Opus 4.8, Claude Opus 4.7, Claude Opus 4.6 and Claude Opus 4.5 cost $5 / $25. Claude Opus 4.1 and Claude Opus 4 cost $15 / $75; both are retired, with Opus 4.1 remaining on Claude Models on Google Cloud (Google managed) and Bedrock, and Opus 4 remaining only on the Google-managed platform.